**Q: I pull hourly token numbers from the Claude usage report, so I assumed the cost report does hourly too. I'd also like costs split by model. How?**

Hourly costs aren't offered there. In the legacy Usage and Cost API for Claude Console organizations, `/v1/organizations/cost_report` has one time bucket size (the interval over which data is aggregated): daily, written `1d`.

Costs can be grouped two ways:

- `group_by[]=workspace_id` splits costs by workspace.
- `group_by[]=description` splits costs by their description.

The second option gets you the model detail. With `description` grouping, responses include parsed fields such as `model` and `inference_geo`, the data residency dimension that shows geographic routing. You can pass both groupings in one request:

```text
group_by[]=workspace_id&group_by[]=description
```